# Review cards: Claude adaptive thinking availability and steering

Adaptive thinking lets Claude choose for each request whether to think and for how long, with no token budget to set. Cover the back of each card and answer from memory.

**Card 1**

*Front:* Which model has adaptive thinking through the Messages API on the Claude API, yet is absent from Claude Models on Google Cloud (Google managed) and Microsoft Foundry (hosted on Anthropic)?

*Back:* Claude Mythos Preview. Apart from that one model, those two platforms carry the same Messages API list as the Claude API.

**Card 2**

*Front:* Name the models that support adaptive thinking on Microsoft Foundry (hosted on Anthropic) but have no listing on Microsoft Foundry (hosted on Azure).

*Back:* There are ten. Six come from two whole families: Claude Fable 5.2, Claude Fable 5.1, Claude Fable 5, Claude Mythos 5.2, Claude Mythos 5.1, and Claude Mythos 5. Three are Opus models: Claude Opus 5.6, Claude Opus 4.7, and Claude Opus 4.6. The last is Claude Sonnet 4.6.

**Card 3**

*Front:* For which API is adaptive thinking listed on Google-managed Google Cloud and the two Foundry hosting options, and with what status?

*Back:* The Messages API, with the status "Available". None of the three platforms has a Managed Agents entry for adaptive thinking.

**Card 4**

*Front:* On which models is "think less" in the prompt an unreliable control, and what replaces it?

*Back:* Claude Fable 5.2, Claude Sonnet 5.5, and Claude Haiku 5.5. Lower the effort level on these models. Effort is the calibrated setting that, along with the request itself, shapes how much Claude thinks.